**Q: Stopped a background agent in Claude Code by mistake. Does it have to start from scratch?**

Not necessarily. Claude Code 2.1.361 (January 6, 2027) changed what happens to running background agents that you stop. Once you send another message, Claude can resume them instead of starting over.

The change covered three ways of stopping a running background agent:

- pressing `x`
- pressing Ctrl+X Ctrl+K
- using a task's Stop button

The condition is the follow-up message: resuming becomes possible after you send one. A practical next step is to tell Claude that you stopped the agent by accident and want it to continue. Run `claude --version` to confirm that you have 2.1.361 or later.